# Test plan: requests the Claude API should refuse when thinking is off

This plan covers the error handling of a client for the Claude API. Each case sends an invalid request on purpose and asserts a 400 response of type `invalid_request_error`. Names in braces are placeholders that the API fills in, so assertions should match the fixed text around them.

**Case 1: an additional field in `thinking`.** Send type `"disabled"` or `"between_tools"` along with `display`, `budget_tokens` or `block_binding`. None of the three may accompany either type. Expected message:

```text
thinking.{type}.{field}: Extra inputs are not permitted
```

**Case 2: effort above `high`.** Set `output_config.effort` to `xhigh`, then to `max`, with thinking off. Run it on Claude Opus 5 and Claude Haiku 5.5 with `"disabled"`, and on Claude Sonnet 5.5 with `"between_tools"`. All three models reject both levels:

```text
output_config.effort '{level}' is not supported when thinking is disabled on this model. Use effort 'high' or below, or enable thinking.
```

**Case 3: a different effort partway through.** With thinking off, include a per-message effort change, meaning an effort setting attached to one message, that sets another level than the one already in effect:

```text
messages.{i}: output_config.effort '{level}' differs from the '{current}' in effect before it; effort cannot change when thinking is disabled on this model. Use effort '{current}', or enable thinking.
```

**Case 4: turning thinking off on Claude Mythos Preview.** Send type `"disabled"` to this model, which always thinks:

```text
"thinking.type.disabled" is not supported for this model. Thinking defaults to adaptive mode when not specified; use "thinking.type.enabled" with "budget_tokens" for extended thinking.
```

Cases 2 and 3 share the words "when thinking is disabled on this model". Match on "is not supported" or "effort cannot change" to tell them apart.